**How do I switch an API key back on programmatically? I've found what look like two different routes.**

The Admin API does offer two, and in a Claude Console organization both are sensitive actions, because enabling a key changes who has access. One is a dedicated endpoint:

```
POST /v1/organizations/api_keys/{api_key_id}/enable
```

The other is a request to the key itself that sets its status:

```
POST /v1/organizations/api_keys/{api_key_id}

{"status": "active"}
```

Whichever you pick, authenticate with an access token that has the `org:admin` scope. By default an API key can't be used to enable another API key through either route, unless an admin has turned on the exception that lets API keys perform sensitive actions.